**Oldest first or newest first: sorting Amazon Bedrock session events**

Events of a Managed Agents session on Amazon Bedrock come back chronologically by default from the beta endpoint `GET /anthropic/v1/sessions/{session_id}/events`, with the earliest `processed_at` value at the start. A client that wants the most recently processed events at the top asks for descending order. The query parameter controlling this is `order`: `desc` sorts latest first, and `asc` is the default that applies when nothing is sent.